**Q: Can I tell whether a spend limit was changed by hand in the Console or by one of our scripts?**

Yes, read the `request_source` field. In the Claude Compliance API feed (`GET /v1/compliance/activities`), it appears on all three activities that track the life of an org-level spend limit: `platform_spend_limit_created`, `platform_spend_limit_updated` and `platform_spend_limit_deleted`. It shows where the change was made:

- `"console"` means the Claude Console.
- `"admin_api"` means the Admin API, which is what a script calling that API would produce.
- `"unspecified"` is the third possible value, and it names neither place.

The field is optional and can be `null`, so your parser should also cope with activities that don't carry a value for it.